A market research agent built on the Claude API makes several model calls and runs a few tools before handing over a report. Its developer has been timing only the first model call and can't see why users still complain about waiting. The measure that matches their experience is time to last token (TTLT): how long until the full task is finished, including every model call and tool run.

The `/claude-api latency-optimize` workflow asks "Which latency metric matters most?" and offers "Time to last token, TTLT" as one of two options. The other is time to first output (TTFT), the wait until the first text or tool call appears after any thinking. The workflow lists whichever fits the application first. Since these users want the finished report, the developer chooses TTLT, which counts the tool runs and later calls her timer missed.